# Troubleshooting: Claude for Government will not accept new messages

**Symptom:** You can sign in to the Claude for Government web portal, but you cannot send messages to Claude. Open the **Usage** tab and match what you see to one of these cases.

**A window shows 100%, and a dot marks the Usage tab.**
Your personal allowance has a 5-hour window and a 7-day window, and filling either one pauses your access. Signing in and browsing the portal still work during the pause. Sending resumes once the full window resets.

**Neither window looks full.**
The Usage page reports only your personal limits, so the cause can lie with your organization. On a self-managed seat tier (a seat tier is the allowance package assigned to you), the organization also draws from a shared credit balance. New messages are blocked when that balance runs out, or when the organization reaches a spend cap that the tenant administrator set. Report either situation to your organization owner. The two causes have different remedies:

| Cause | What clears it |
|---|---|
| Shared credit balance is spent | Anthropic adds credits to the account |
| Spend cap is reached | The cap resets, or a tenant administrator raises it |

**The page reads "No seat tier assigned".**
No seat has been given to you so far. The page has no allowance to show, and messaging Claude is unavailable until you have a seat. Your organization owner is the person to ask for one.